A successful request for a single Claude Tag Bundle (a named set of access for Claude in Slack) answers with HTTP 200 and a JSON body. In the example response, the body holds `id`, `display_name`, `description`, `instructions`, and a `type` of `"bundle"`, along with `created_at` and `updated_at` timestamps written like `"2019-12-27T18:11:19.117Z"`. The Claude API's beta Get Bundle endpoint names this return value `BetaClaudeTagBundle`.